**Sizing exercise: three Compose servers drop their pooler (self-hosted Claude Managed Agents)**

*Scenario.* A deployment of self-hosted Claude Managed Agents has three servers on Docker Compose. They reach the database through PgBouncer, a connection pooler, in transaction mode. The team wants release 0.20.0 and has chosen to connect directly to the database.

*Why not only update PgBouncer first?* Release 0.20.0 needs PgBouncer 1.26 or later in transaction mode, and without it agents' sessions can end permanently. The release running today, however, can stall behind 1.26 or later. Leaving transaction mode before the upgrade avoids both problems. The same reasoning covers Azure's built-in PgBouncer.

*How many connections?* The database and any pool must allow 29 connections for each server on Docker Compose, so three servers need 3 × 29 = 87. On Kubernetes the figure is 58 for each server, and three servers would need 174. The team raises the limit before it switches.

*Which files change?* The servers' connection string (`database.url` on Kubernetes) now points at the database itself. The team edits it in the files of both releases, so that a rollback also connects directly. It then applies the change only to the release running now, at a quiet time, since requests can fail during the switch.

*How is success checked?* Once any restart has finished, the team starts a session to confirm that the servers work.

*Is the pooler gone for good?* It doesn't have to be. When the team is sure that it will keep 0.20.0, transaction mode is an option again on PgBouncer 1.26 or later.